Three short tests show whether a Zoom Meeting SDK integration on iOS has its basics in place. One looks at whether initialization and authentication succeed before the app tries to join or start. Another looks at whether join/start completes once on the target platform with no stale state. The third covers audio, video and share, the core media controls, which should respond to expected events. The partner-built Zoom plugin for Claude calls these the "Quick Probes" in its Meeting SDK iOS 5-Minute Preflight Runbook.